Out of habit, a data analyst wrapped his weather key so that quote characters ended up in the value, and a stray space came along when he pasted it. Now the setup script for Anthropic's road trip planner quickstart will not accept it, and he wants to know why.

The refusal is deliberate. `./agents/setup.sh` rejects any vendor key that has quotes or spaces in it, because the key is interpolated into a YAML body. The rule covers both vendor keys, `NATIONAL_PARK_SERVICE_API_KEY` and `WINDY_API_KEY`.

The fix is to open `.env`, make sure each key contains no quotes or spaces, and run the script again:

```bash
./agents/setup.sh
```